`ant apply` is the CLI command that syncs file-based definitions of agents and environments for Claude Managed Agents (beta). Keeping those definitions as version-controlled files and syncing them with this command is the recommended approach. Creating them in code, for instance with the Anthropic Rust SDK, is the fallback: the create calls belong in a setup step, and the IDs that come back should be stored.